In some Claude Managed Agents sessions, tool calls come from scripts, and more than one script can make use of the shell, the place where bash commands run. This behavior belongs to sessions with async tools. Claude Managed Agents is in beta, and the pattern of calling tools from scripts holds under that async tools condition.